An example brief and an uncertainty flag are two ways to improve an applicability brief, the analysis of how a regulation applies to a company, drafted in Claude Cowork. The example is a past brief the user likes, dropped into the working folder so Claude matches its structure and voice. The flag is a line added to the prompt: "flag any provision where you're not sure it applies to us." It shows which applicability calls to check first during review.